A well-formatted Slack announcement, written from a topic and saved as a draft, is one of the things the Slack plugin for Claude Code can produce. The plugin, kept in Anthropic's `knowledge-work-plugins` GitHub repository, asks for the subject of the announcement as an argument. The command that composes the announcement and stores it as a draft is:

```
/slack:draft-announcement <topic>
```